Each server entry in `mcp_servers` can include an `authorization_token` field, and the MCP connector (beta) of the Claude Messages API uses it to pass credentials to a remote Model Context Protocol (MCP) server that requires OAuth. The field holds an access token and sits beside the server's `type`, `url` and `name`:

```json
{
  "mcp_servers": [
    {
      "type": "url",
      "url": "https://example-server.modelcontextprotocol.io/sse",
      "name": "authenticated-server",
      "authorization_token": "YOUR_ACCESS_TOKEN_HERE"
    }
  ]
}
```

Replace the placeholder with a real token, obtained by completing the OAuth flow before the API call.